**Where to put a long playbook for Claude in Slack**

A team that wants Claude to follow a lengthy playbook in a Slack channel should store it in a repository Claude can read and should not ask Claude to memorize it. Only brief instructions are worth saving to the channel's memory, because one long entry pushes out room for the others. The constraint behind this advice is Claude Tag's per-channel memory budget, which is limited.